A recruiting software company sells both directly and through consultancies. A manufacturer that uses the product under a consultancy's contract asks for the stronger safeguards offered to other clients, and a developer starts looking it up on Anthropic's list.

The lookup is premature. For Enterprise Frontier Safeguards (EFS) on Claude Platform, eligibility is open only to a customer holding a direct agreement with the platform, here the recruiting company. The manufacturer has none, so it is treated as a customer without EFS.

The developer's eligibility logic should run in this order:

1. Confirm that a direct agreement exists.
2. Apply the company's own criteria, if it has criteria that Anthropic approved in writing.
3. Match the customer against Anthropic's eligibility list.

Approved criteria always come ahead of the list.